Months of infrastructure work stood between a prototype agent and anything users could see, by Anthropic's account: teams had to build sandboxed code execution, checkpointing, credential management, scoped permissions and end-to-end tracing. Each model upgrade then meant reworking the agent loop again. Anthropic's claim, made in April 2026, was that this path could shrink to days, with teams reaching production 10x faster, by using its new product, Claude Managed Agents.